An escape-room company runs an in-game hint bot on the first-party Claude API. Its fallback for a busy Saturday is a binder of printed clues. The developer has considered a second route through AWS but suspects that an Anthropic-operated offering would simply draw on the same capacity.

Claude Platform on AWS has its own capacity pool, separate from the first-party Claude API and also separate from Amazon Bedrock. Running workloads on more than one of these platforms and failing over between them is supported, so the hint bot can keep its current route and switch to Claude Platform on AWS when needed.

The developer should note who controls the ceilings on each AWS route. Anthropic manages rate limits and quotas for Claude Platform on AWS. On Amazon Bedrock, for both `bedrock-mantle` and `bedrock-runtime`, AWS manages them.